**`cfu_[topic-slug]_teacher.html`**

`cfu_[topic-slug]_teacher.html` is the teacher-facing document of the `k12-check-for-understanding` skill, part of Anthropic's anthropics/k12-teacher-skills repository. The skill builds a short formative check for a math standard, and this file is its teacher guide. It holds a meta block, callouts for the focus and the progression, every item repeated in full, the correct answer, the interpretation guide, and a summary of what to look for. A separate student file is produced with it.